`OnlyNamedRolesMayRemove` is a deny statement in the trust policies of the transcripts and review roles for a customer-held Amazon S3 bucket under Enterprise Frontier Safeguards (EFS) on Claude Platform. It blocks `sts:AssumeRole` with a removal source identity (the session label that unlocks permanent deletion) unless the caller is a named role. Only `anthropic-storage-broker-transcripts` may use `anthropic-efs-transcripts-removal`, as shown below. Only `anthropic-review-broker-cases` and `anthropic-review-broker-aws` may use `anthropic-efs-review-removal`.

```yaml
- Sid: OnlyNamedRolesMayRemove
  Effect: Deny
  Principal: {"AWS": "*"}
  Action: sts:AssumeRole
  Condition:
    ArnNotEquals:
      aws:PrincipalArn: ["arn:aws:iam::804820989669:role/anthropic-storage-broker-transcripts"]
    StringEquals:
      sts:SourceIdentity: anthropic-efs-transcripts-removal
```